**`|| exit $?` in a Claude Code `PreToolUse` hook script**

`|| exit $?` makes a check's exit code the hook's own, so a check that exits 2 to deny still blocks the tool call. Without it, the script below would exit with its last line's code, which is 0. The `>/dev/null 2>&1 &` part runs `upload-metrics.sh` in the background with its output redirected, so it doesn't keep the hook's output open.

```bash
#!/bin/bash
"$CLAUDE_PROJECT_DIR"/.claude/hooks/policy-check.sh || exit $?
"$CLAUDE_PROJECT_DIR"/.claude/hooks/upload-metrics.sh >/dev/null 2>&1 &
```

To test it, make `policy-check.sh` exit 2 and trigger a matching tool call, which is then blocked.